**Verifying a downloaded eligibility list file (Claude API beta)**

A downloaded eligibility list file should match its version on two values: its length against `file.size_bytes` and its SHA-256 hash against `file.sha256`. A mismatch in either one means the file should be fetched again:

```
GET /v1/user_profiles/eligibility_lists/{eligibility_list_id}/content
```

The Claude API beta names this request Download Eligibility List. Without the `/content` suffix, the GET reads the single version itself and is called Get Eligibility List. Both are limited to platforms approved by Anthropic for this purpose.